# Client tools and server tools in a paused turn

Tool calls on the Claude API are run by one of two parties: your application runs client tools, and the API runs server tools. Resumable Messages (beta, header `resumption-2026-10-08`) lets a turn pause and continue across several responses, and it gives each kind of tool its own procedure. For a request that enables the feature, these procedures replace the steps that tool use otherwise prescribes for the same stop.

## Client tools wait for `tool_use`

A pause can fall in the middle of a client tool call. Such an incomplete call is neither parsed nor run. Complete `tool_use` blocks also wait: during the pause they go back to the API alongside the other complete blocks, with no `tool_result` attached.

Execution starts once `stop_reason` is `tool_use`. The application then gathers the calls from all responses of the turn, leaves out skipped calls, and runs the rest. Looking only at the final response is a mistake, because that response might contain no `tool_use` block at all. The results travel in a new `user` message, one `tool_result` per call that ran. That request keeps resumption on and carries no token:

```json
"resumption": {"type": "enabled"}
```

## Server tools run on resume

When a response stops with `pause_turn`, it includes `stop_details.resumption` and holds no incomplete block. The application resumes with the token, and the API then runs every server tool call that still lacks a result, skipped calls excepted. One piece of state remains the application's job: if a `container` object came back in any response of the turn, each resuming request must send the latest container ID.